**Packaging print-prep know-how**

A 3D-printing service wants its quoting agent to use a main instruction file plus a table of materials. On disk the two files sit in unrelated directories, and the developer isn't sure how to name them when publishing.

The `anthropic_skill` resource of the Anthropic Terraform provider publishes a folder of files as a skill. Each `file` block has a `path`, the file's location within the skill, and three rules apply:

- All `path` values begin with the same top-level folder.
- `SKILL.md` sits directly inside that folder.
- The folder's name matches the `name` in the `SKILL.md` frontmatter.

With `name` set to `print-prep` in the frontmatter, the blocks inside the resource look like this:

```hcl
file {
  path   = "print-prep/SKILL.md"
  source = "docs/quoting/SKILL.md"
}

file {
  path   = "print-prep/materials.md"
  source = "data/materials.md"
}
```

Here `source` is each file's path on disk.